An API key from another organization, meaning any Claude organization other than the one running the session, fails on two example calls from a Claude Managed Agents (beta) cloud sandbox with `limited` networking. Reading a session fails, and deleting a memory store fails too. The reasons differ: the read fails because another organization owns the key, while the deletion would fail with a key from any organization. Keys from trusted organizations don't count as another organization's, except when a call triggers a Claude Code routine.